Watching an agent work in the Claude Managed Agents beta means handling three event types. Tool calls arrive as `agent.tool_use`, whose input may hold a `file_path` or a `command`. The agent's words arrive as `agent.message`. A `session.status_idle` event reports the stop reason and marks the point to leave the loop. In Python, all three come from iterating over `client.beta.sessions.events.stream`, given the ID of a created `session`.

```python
BETAS = ["managed-agents-2026-04-01"]

with client.beta.sessions.events.stream(session.id, betas=BETAS) as stream:
    for ev in stream:
        if ev.type == "agent.tool_use":
            print(ev.name, ev.input.get("file_path") or ev.input.get("command") or "")
        elif ev.type == "agent.message":
            print("".join(b.text for b in ev.content if b.type == "text"), end="")
        elif ev.type == "session.status_idle":
            print(ev.stop_reason.type)
            break
```